A pipeline that replaces a secret should pause for a few minutes before revoking the previous one at the outside service. The switch isn't instant: it can take about a minute, and tasks that Claude has already begun move to the new secret too. This timing describes how Claude Tag handles a rotated Bundle credential updated through the Claude Tag API, which is in beta and available only to Claude Enterprise organizations.